**Catching a write outage that heals itself overnight**

Write failures that begin after one daily check of a customer-owned storage bucket and end before the next can pass without a trace in what Anthropic reports. The direct way to notice them is to confirm, while sending Claude API requests, that objects are reaching the bucket. A second habit, catching up on missed events on a regular schedule such as once a day, also belongs in the plan. Both habits back up the `external_storage` events of organization webhooks (beta), which might stay silent in that window while `status.healthy` keeps its value.